Dele is a computer science student who wants to check a course project for security vulnerabilities. A bare list of findings would teach him little, so he asks whether the output of a scan can be examined in more depth with AI help.

With the Black Duck Security Scanner plugin from the Claude marketplace, the output is provided in a form meant for that. Its listing states: "Results are exposed as MCP resources for detailed AI-driven analysis." The plugin offers Black Duck MCP, which brings Black Duck Signal's security analysis into Claude Desktop, and MCP resources are the form in which it makes each scan's results available. Dele scans his git changes, a file or the full project, and the results are then there as resources for closer analysis. The source content he scans is transmitted to Black Duck's remote analysis endpoint for processing.